Amazon Bedrock, Amazon Bedrock (bedrock-runtime), Claude Models on Google Cloud (Anthropic managed), Claude Models on Google Cloud (Google managed) and Microsoft Foundry form one group for the tool runner, the helper in Anthropic's SDKs that automates Claude's agentic loop. On these five platforms the tool runner is listed for a single API, the Messages API, in beta and for all models. None of them has a Managed Agents entry; that entry appears for the Claude API and Claude Platform on AWS.